Fatima, a staff engineer at an online retailer, is drafting a short team policy on automated review. She wants to settle how much people should rely on it and how to make it better over time.

The README of Anthropic's Code Review Plugin offers five practices for `/code-review`. It recommends maintaining clear CLAUDE.md files, the repository's guideline files, because compliance checking improves with them. It advises trusting the 80+ confidence threshold, since issues are scored 0-100 and false positives are filtered. The command should run on all non-trivial pull requests. Agent findings are to be treated as a starting point for human review. Finally, CLAUDE.md should be updated based on recurring review patterns.

Fatima's policy keeps human reviewers in place, following the fourth practice, and asks the team to revise CLAUDE.md when the same kind of issue keeps returning.